Research, engineering and design teams at one global trading firm built AI into their everyday work, and adoption there sped up with every new model generation. Anthropic's case study "Frontier intelligence a trading firm can trust" describes the outcome as Claude being deployed nearly wall-to-wall across the organization. The firm it is describing is Jane Street.